**Briefing: Access-to-Justice Artifacts in Claude for Legal**

**Summary.** The Claude for Legal gallery, which Anthropic introduced on October 28, 2026, contains nine access-to-justice artifacts. Artifacts are interactive tools that teams use and share in Claude. Five of the nine came from nonprofit and public interest organizations that Anthropic supported with Claude credits.

**The five tools, by builder.**

- *Zealous* built Criminal Charge Reality Check. Given a criminal charge, it shows defense teams the sentencing range, public data on how those cases usually end, and standard playbooks for release. It covers New York only.
- *Mobile Pathways* built Immigration Papers Reader, which converts a client's immigration paperwork into a plain-language first read of key dates and missing documents.
- *Rising for Justice* built two, both based on D.C. law. Rent Ledger Reviewer helps attorneys preparing an eviction case find errors in a landlord's rent ledger. Record-Sealing Screener helps attorneys assess whether a client's criminal record is eligible for sealing.
- *The Access Project* built Record Clearance, which helps legal aid teams work out whether a client's record can be cleared under their state's rules.

**Funding.** Anthropic said in the same announcement that it was funding public interest groups building artifacts for access-to-justice work, as well as legal education programs teaching tomorrow's lawyers to build with Claude.

**Background.** According to Anthropic, the access-to-justice work builds on the Oxford Justice Innovators Programme. That is Anthropic's 12-month program with the Oxford Institute of Technology and Justice and Microsoft, and it supports up to 10 innovators expanding access to justice.